**Q: I'm new to the Claude API and want something I can paste into a terminal to see which plugin marketplaces our company has. What's the shortest curl command?**

Two headers and the URL of the List Plugin Marketplaces endpoint are enough:

```bash
curl https://api.anthropic.com/v1/organizations/plugin_marketplaces \
    -H 'anthropic-version: 2026-10-21' \
    -H "Authorization: Bearer $ANTHROPIC_API_KEY"
```

Set `ANTHROPIC_API_KEY` to an Admin API key with the `read:plugins` or `read:org_audit` scope, or to a Compliance Access Key with `read:compliance_org_data` (accepted only while the Compliance API is enabled). If your key has no organization of its own, add the `organization_id` query parameter. The call works only for Claude Enterprise organizations, and not for Claude Platform (Claude Console) organizations or those with HIPAA readiness enabled.